**Q: Does the order of the stream helpers matter?**

*Code review question. A colleague put the usage lookup above the printing loop in our Claude API code (Anthropic Ruby SDK). I said it's fine since the stream surely replays its text. Am I right?*

Unfortunately not. `stream.accumulated_message` reads the stream to its end, and once a stream is consumed, `stream.text` yields nothing. With your colleague's ordering, the printing loop would have no text to print. The rule is to call `stream.text` before `stream.accumulated_message`:

```ruby
stream = client.messages.stream(
  model: :"claude-opus-5-6",
  max_tokens: 64000,
  messages: [{ role: "user", content: "Write a haiku" }]
)

stream.text.each { |text| print(text) }   # first

message = stream.accumulated_message      # second
puts message.usage.output_tokens
```

This order gives you the live text and then the final usage.